# Worked Example: Sample Size Inputs for a Blood Pressure Trial

This example follows Step 4 of the clinical-trial-protocol skill from Anthropic's anthropics/healthcare repository, using the skill's own illustrative blood pressure figures. The skill directs Claude to finish the sample size calculation before writing Section 9 of the protocol, by collecting parameters from the user and running a calculator script.

**Reading the protocol.** Claude takes the primary endpoint from Section 3 (Objectives and Endpoints). Suppose it reads "Mean reduction in systolic blood pressure at 6 months". From Section 4 (Study Design), Claude determines whether the trial is a randomized controlled trial (RCT) or single-arm, and whether it tests superiority or non-inferiority.

**Asking the user.** A mean change is a continuous endpoint, so Claude asks for three things: the expected effect size, meaning the mean difference between groups; the expected standard deviation; and the study design. It shows values from similar trials, such as "5 mmHg reduction expected" and "Standard deviation typically 15 mmHg", which the user may confirm or replace. In this example the user confirms both and chooses superiority.

**Optional parameters.** Claude offers to customize alpha (Type I error rate, default 0.05), power (default 0.80) and expected dropout rate (default 0.15). The default answer is No, and this user accepts it. Had the answer been Yes, Claude would have asked for each value.

**Running the script.** With these inputs the command becomes:

```bash
python scripts/sample_size_calculator.py \
  --type continuous \
  --effect-size 5 \
  --std-dev 15 \
  --alpha 0.05 \
  --power 0.80 \
  --dropout 0.15 \
  --design superiority \
  --output waypoints/02_sample_size_calculation.json
```

The skill's README cautions that its protocols do not substitute for professional biostatistician review.